**Why was a small script killed for memory in Managed Agents?**

*With async tools in Claude Managed Agents (beta), a tiny script of mine was ended while a heavy one survived. Isn't the memory limit per script?*

It is shared. The server caps the combined memory of all open scripts on a thread, and the total includes every script, its data and its open calls. When the total goes over, the server ends one or more scripts, closes the calls they had open, and gives the agent an error. The script that gets ended may be a different one from the script that pushed the total over.

The cap also isn't constant: it can drop while other threads or sessions are consuming a lot of memory.